**Tracing a listed Bedrock session back to its agent**

A list of Managed Agents sessions on Amazon Bedrock tells the reader which agent, and which version of it, each session was created from, and nothing further about that agent. Reading the copy of the agent that a session holds requires retrieving that session individually. In responses from the beta endpoint `GET /anthropic/v1/sessions`, this short reference of `id` plus `version` is the `agent` field, typed `BetaManagedAgentsBedrockSessionListItemAgent`.

```json
{ "id": "agent_011CZkYpogX7uDKUyvBTophP", "version": 1 }
```